# When to move content out of the main skill file

An Agent Skill whose instructions have grown long is a candidate for splitting. The reason lies in activation: after an agent chooses to use a skill, everything in the skill's main file gets loaded, however lengthy it is. Authors working with the Agent Skills format should therefore think about moving longer material into other files and referring to them from the main one. The main file that is loaded whole on activation is `SKILL.md`.